Who pays when an API key, not the customer's OAuth access token, authenticates a Claude API call from a Linked billing app in the Claude Platform OAuth beta? The developer pays if the call carries no billing markers, and the developer still pays if it carries only the `anthropic-user-profile-id` header. The charge stays off the developer in one arrangement, where the call either fails or is billed to the customer identified by the header. That arrangement is the header together with `billing_policy` set to `bill_to: "user_profile"`.